Making a Claude-built study app match a particular course takes the full course material. A summary gives weaker results, since Claude is better at extracting structure and deciding which content to prioritize when it has the complete text. Paste the entire syllabus, chapter or set of lecture notes into the chat. Substantial material like this can be handled by Claude's context window, which holds what Claude works from during the conversation.